Halfway through setting up a podcast transcript summarizer, a developer created her credential for calling Claude, closed the dialog to answer a message, and came back ten minutes later. She never copied the string, and now she is hunting for a way to reveal it again.

The Claude Console shows a new Developer API key, the secret that lets code call the Claude API, in full only once. When a key is lost, the remedy is to create a new one.

She returns to `platform.claude.com/keys/api-keys`, clicks **Create key**, names the key, and chooses its **Expires**, **Linked account** and **Scope** settings. This time she copies the full key while it is on screen and stores it somewhere safe, such as a secrets manager. From that stored copy she can set `ANTHROPIC_API_KEY` whenever she needs it.